`browser_toolset_20260801` is the identifier of Anthropic's browser use tool. It is a client toolset, available to Anthropic API accounts, that lets an agent read and act in a browser. The browser in question is one that the developer's own application hosts, so the developer supplies the browser and the toolset gives the agent a way to read what is in it and to take actions there.